Every Monday, Dana assembles notes for her director's meetings by hand, drafts a dozen replies, and writes a summary for leadership. She builds internal tools for her company and wonders what an agent for these chores would look like.

In Anthropic's Agent SDK workshop (`anthropics/agent-sdk-workshop`), the closest match is the `chief-of-staff/` breakout. A breakout is an exercise in which you build an agent for one use case by combining pre-built tools and sub-agents, with no code writing. This one covers meeting prep, email drafting and exec briefings, and it suits people who work on workflow automation, productivity or internal tools. Dana would run the starting configuration with `./workshop breakout <name>` to see the baseline, then adjust the component picks and system prompt in `config.py`. The tools read mock JSON from the breakout's `data/` folder.